**Division of labor in client-side tool use**

With client-side tool use, a Claude support chatbot can take actions and retrieve information dynamically, and the work is split between two parties. Claude decides which tool fits and fills in the arguments. The application then executes the code. In Anthropic's car insurance example, which runs on `claude-opus-5-6`, the `get_quote` tool definition performs no calculation of its own. It signals to the application that a tool should be used with the arguments Claude specified, and a Python function written by the developer produces the premium.